**Q: Is there some way to get my app onto Vercel without leaving Claude Code?**

Yes. The Claude plugin marketplace on claude.com lists a plugin called Vercel, with the tagline "Build and deploy web apps and agents." Its purpose is to let developers deploy and manage their applications on Vercel directly from Claude Code. Once it is installed, the plugin connects Vercel's deployment platform to the place where you are already writing code, so shipping an application and looking after it become tasks you handle in Claude Code. The listing sits at claude.com/marketplace/plugins/vercel, and it includes a link for viewing the plugin's source.